**Deployed a change to our Claude Enterprise MCP tunnel on Kubernetes. How do I watch it roll out?**

Run two commands, in this order:

```bash
kubectl -n mcp-tunnel rollout status deployment/mcp-tunnel
kubectl -n mcp-tunnel get pods -l app.kubernetes.io/component=gateway
```

The first follows the rollout of the `mcp-tunnel` deployment. The second lists the pods with the label `app.kubernetes.io/component=gateway`. The same pair applies whether you deployed with Helm, Argo CD or `kubectl apply`.

In the pod list, look for two things: no old pod is left, and each new pod is Ready, which means connected to Anthropic. If your install uses another install name, substitute it for `mcp-tunnel` in both commands.